**How does my wrapper process detect that a hook deferred a tool call in a `claude -p` run?**

Look at `stop_reason` in the result. When a Claude Code `PreToolUse` hook returns `permissionDecision: "defer"`, the tool isn't executed, the pending call remains in the transcript, and the turn ends with `stop_reason: "tool_deferred"`. The result also has the `session_id` and a `deferred_tool_use` field holding the tool's `id`, `name`, and `input`:

```json
{
  "type": "result",
  "subtype": "success",
  "stop_reason": "tool_deferred",
  "session_id": "abc123",
  "deferred_tool_use": {
    "id": "toolu_01abc",
    "name": "AskUserQuestion",
    "input": { "questions": [{ "question": "Which framework?", "header": "Framework", "options": [{"label": "React", "description": "Component library"}, {"label": "Vue", "description": "Progressive framework"}], "multiSelect": false }] }
  }
}
```